**Q: I generate my Terraform config for an Anthropic Bedrock agent from a template, and sometimes there's nothing to exclude from `web_fetch` URL sources. I figured an empty `except` list just means exclude nothing. Does that work?**

It doesn't, because an empty list is rejected. In the Anthropic Terraform provider's `anthropic_beta_bedrock_agent` resource, `except.tools` under `web_fetch.url_sources.client_tool_results` or `server_tool_results` lists the tools whose results do not contribute URLs that `web_fetch` may fetch. The list takes between 1 and 128 entries, and each must have a different name. When no tool's results should be left out, use "all" instead. A valid exclusion looks like this:

```terraform
server_tool_results = {
  except = { tools = [{ name = "web_fetch" }] }
}
```